The `/alts-brief` skill, part of Anthropic's Claude for Financial Advisors plugin for Claude Cowork, prepares a meeting-ready brief on a household's alternative investments. It limits where the brief's contents may come from. Every commitment, NAV (net asset value), capital call, distribution, fund name and metric must come from one of three places: a read of a connected alts platform (iCapital, Addepar or CAIS), a fund document, or the advisor. The skill instructs Claude never to take any of them from a guess, a prior brief, or knowledge of the manager.